Agent connectors, the admin-configured credentials that Claude holds itself, let Claude investigate and resolve issues on its own, according to the README of the claude-tag-oncall plugin for Slack. The README adds that even read-only access covers the whole investigating side. It draws a consequence for reporting: when an investigation had to lean on pastes and exports, the final report ends with one line recommending an agent connector for the tools that were missing.